Blocks of type `code_execution_result` carry Python execution results under `code_execution_20250522`, the legacy version of Claude's code execution tool. Once requests specify a current version (`code_execution_20250825` or later), the API no longer sends them. A parser with a branch for `code_execution_result` therefore needs new branches for the Bash and file operation response types, `bash_code_execution_result` and `text_editor_code_execution_*_result`.